**Q: Give me the full list of places an MCP server's name lives. Claude Sonnet 5.6 won't accept ours, and some sessions are mid-conversation. We use the Go SDK.**

With the MCP connector there are three:

1. `mcp_servers` (Go: `MCPServers`)
2. `tools` (Go: `Tools`)
3. In a running conversation, the `server_name` (Go: `ServerName`) of each `mcp_tool_use` block that you send back

The third edits earlier turns, which returns errors by default on Claude Sonnet 5.6. For those sessions, send the `thinking-binding-controls-2026-08-01` beta header and set `prefix_mismatch_behavior` (Go: `PrefixMismatchBehavior`) until the conversation ends:

```json
"thinking": {
  "type": "adaptive",
  "block_binding": { "prefix_mismatch_behavior": "drop_block" }
}
```

The API drops the failing thinking blocks. Treat this as a stopgap, since it can raise output tokens.